Under a Claude Enterprise IP allowlist (beta), users connecting from outside the listed IP ranges lose access to the organization in these places:

* Claude in a browser, the desktop apps, and the mobile apps
* Claude in Chrome, the Office add-ins, Cowork, and Remote Tools
* Claude Code, when they sign in with their Claude account

Connectors and artifacts in these apps are blocked too, apart from artifacts that a user shared outside the organization. Claude Design, Claude in Slack, and Claude Academy aren't covered.